A literary translation service wants each novel rendered in one response, around 200k tokens, and can wait overnight. Its developer currently glues chapters together and is choosing among the newest Claude models.

Model choice decides whether one response is possible. On the Message Batches API, the beta header `output-300k-2026-03-24` allows up to 300k output tokens, for these models:

- Claude Opus 5.5, Opus 5, Opus 4.8, Opus 4.7 and Opus 4.6
- Claude Sonnet 5.5, Sonnet 5 and Sonnet 4.6
- Claude Haiku 5.5

Claude Mythos 5.2 (verified organizations only), Claude Fable 5.2, Claude Opus 5.6 and Claude Sonnet 5.6 are not among them, and their stated maximum is 128K tokens on the synchronous Messages API. To drop the gluing step, the developer picks a listed model such as Claude Opus 5.5, submits through Message Batches and sends the beta header.